**When is it safe to shut down?**

*Our plan is to stop the Python worker host the moment the webhook has been acknowledged, to save on idle time. This is a self-hosted Claude Managed Agents environment. Any catch?*

The acknowledgement comes before the work, so that moment is too early. Your handler responds while a background coroutine (call it `drain()`) is still claiming work items and running them through `handle_item()`. The process must keep running until that drain finishes.

Python adds a second point: if your web framework may garbage-collect the task, hold a reference to what `asyncio.create_task` returns.

```python
running = set()

task = asyncio.create_task(drain())
running.add(task)
```

Remove tasks from the set as they complete. A poller configured with `drain=True` stops once the queue is empty, which gives the background task a definite end to wait for.